# Code Review: A Custom Subagent and a Plugin for Claude Code

The pull request adds one line to a custom agent file's frontmatter and enables a plugin that ships command hooks. The value is shown as a placeholder.

```diff
+autoCompactWindw: <value>
```

**Comment 1: the field name is misspelled.** The correct name is `autoCompactWindow`. Claude Code 2.1.296 (October 9, 2026) added it so that a subagent can auto-compact, that is, condense its conversation automatically, earlier than the main conversation's window. It is also accepted in `--agents` definitions if we define the agent that way.

```diff
-autoCompactWindw: <value>
+autoCompactWindow: <value>
```

**Comment 2: a debug run would have caught this.** Version 2.1.296 improved `--debug` so that it names frontmatter fields it does not recognize in custom agent files, with a hint for likely typos. Please run `claude --debug` before merging.

**Comment 3: check the hook timings.** During that run, look at the hook lines. Starting with 2.1.296, command hooks on tool calls, prompts, SessionStart and Stop log their command, plugin, outcome and duration on finishing, which makes a slow hook identifiable.

**Comment 4: look for a name clash.** If another enabled plugin has the same name, a plugin's hooks can be left out. Open `/plugin`, where 2.1.296 added a note on a plugin in that state.

**Comment 5: state the minimum version.** Everything above needs 2.1.296 or later, so the description should tell teammates to check `claude --version`.